**Q: Lots of MCP message types. Any simple way to group them?**

Two main categories cover them in the Model Context Protocol (MCP).

The first is request-result messages. These come in pairs: one side sends a request and expects a result back, as with a Call Tool Request and its Call Tool Result.

The second is notification messages. These travel one way, inform the other side about an event, and do not require a response. A Progress Notification about a long-running operation is an example.

To sort an unfamiliar message type, ask whether its sender is expecting an answer. If so, it belongs to a request-result pair, and if not, it is a notification.